**`BetaThinkingCapability`**

`BetaThinkingCapability` gives a model's thinking capability details in the Claude platform's beta Models API. It has two fields: `supported`, a boolean saying whether the model supports the capability, and `types`, a `BetaThinkingTypes` object covering the supported thinking type configurations. Inside `types` are four entries, `adaptive`, `between_tools`, `disabled` and `enabled`, each with its own `supported` boolean.

```json
{
  "supported": true,
  "types": {
    "adaptive": {"supported": true},
    "between_tools": {"supported": false},
    "disabled": {"supported": true},
    "enabled": {"supported": false}
  }
}
```